A Claude Cowork scheduled task that runs more often than once an hour remains on the computer, and so does one that uses a project saved on that computer. These are two examples of tasks left in place by the move to the cloud, the process in which Claude Desktop transfers scheduled tasks saved on a computer so they run in the cloud.